**Screen readers and the words on a Claude button**

A label such as "Link your Claude account" already tells a screen reader user what the control is, so the logo next to it should be hidden from screen readers. The requirement covers every Claude button for sign-in or Linked billing in Claude Platform OAuth (a prerelease Beta Service), including ones that mobile and desktop apps build without HTML from the `claude-logo.svg` file. In the HTML version, the attribute that does the job is `aria-hidden="true"`, placed on the logo's `<svg>` element.